When the season ends, a community theatre's ticketing developer wants to tidy up the agent runs that built seating plans. He has tracked them by hand in a spreadsheet and suspects it is incomplete. Some runs should be put away and some throwaway tests should be removed.

In Claude Managed Agents these runs are sessions, and the TypeScript SDK manages them with three beta methods. `list()` shows the sessions, while `archive` and `delete` each take a single session ID:

```typescript
// List sessions
const sessions = await client.beta.sessions.list();

// Archive a session
await client.beta.sessions.archive("sesn_011CZxAbc123Def456");

// Delete a session
await client.beta.sessions.delete("sesn_011CZxAbc123Def456");
```

The sample repeats one ID to show both calls, and in practice he picks one action per session. He can replace the spreadsheet with the list call, archive the production runs and delete the experiments.